Two regional courier firms have merged, and their tracking-update writers now share one codebase. One firm runs an open-source system for machine identity, the other pays a vendor for it, and the lead developer fears having to standardize before either half can call Claude.

Both can stay, provided one condition holds. SPIFFE is the CNCF standard for issuing identity to workloads. SPIRE is its open-source reference implementation, and several commercial products also issue SPIFFE-conformant identities. Anthropic's Workload Identity Federation works with any SPIFFE implementation that emits OIDC-compatible JWT-SVIDs, the signed tokens that carry a workload's identity.

The developer's check for the paid product is therefore whether it issues such tokens, including the `iss` and `iat` claims that Anthropic requires. X.509-SVIDs are not accepted from any implementation. The SPIFFE project site lists commercial software that implements the standard.